**`event_delta` text and `agent.message` content on a thread stream (Python SDK)**

An `event_delta` on a Claude Managed Agents (beta) thread stream exposes its fragment at `event.delta.content.text`, and printing it with `end=""` joins fragments into running text. The buffered `agent.message` that follows is the authoritative record. Render it by walking `event.content` and printing `block.text` for blocks whose `type` is `"text"`. The fragments are best effort and may stop early if the server sheds deltas under load, whereas the buffered message arrives complete.

```python
for event in stream:
    match event.type:
        case "event_delta":
            print(event.delta.content.text, end="")
        case "agent.message":
            print()
            for block in event.content:
                if block.type == "text":
                    print(block.text, end="")
            print()
```